Starting the event stream ahead of the first message is not quite enough in a shell script for Claude Managed Agents (beta): if the send follows immediately, an event may be lost while the connection is still being made. Anthropic's `ant` CLI stays silent on connect, so the script waits a second instead. That is the job of `sleep 1` in this pattern, which needs `ant` 2.14.1 or later and `jq` for its read loop:

```sh
exec {stream}< <(ant beta:sessions:events stream --session-id "$SID" --format jsonl)
sleep 1
ant beta:sessions:events send --session-id "$SID" \
  --event '{type: user.message, content: [{type: text, text: "Summarize X"}]}'
```